# Decision guide: wait, send a message, or start over in self-hosted Claude Managed Agents

A session that stops making progress needs one of a few responses, and the symptom decides which.

**No error, stuck at a tool call: get a worker running.** A worker is the process that executes tools such as `bash`, and it must be polling the session's environment. With none present, replies still arrive until the first call that needs a worker, where the session waits silently. It resumes as soon as a worker runs that call. Memory stores that fail to mount also cause a stall.

**`tool_use_limit_reached_error`: send a `user.message`.** That continues the session. A client that sends the message automatically needs a session budget, because otherwise nothing caps what the session spends. One cause is a fixed limit: the primary thread produced 500 consecutive replies that called tools without any answer from a worker or client in between, which can happen to an agent that calls only MCP tools.

**MCP tools missing: fix the connection, then send a message.** When an MCP server is unreachable, the session carries on without its tools. Correct the connection or authentication failure first. If the MCP server sits inside your network, confirm that your server is permitted to reach a private address. A new message then triggers another attempt, as most failed connections are retried every turn.

**MCP tools still missing: start a new session.** Certain failures are never retried. If the failure was a `401`, attach a vault containing that MCP server's credential to the new session.